**Prompts, conversations and settings in a console-managed deployment**

Prompts travel only to the organization's own inference provider, and conversations remain on the device, even when Anthropic hosts the settings for Claude Desktop on third-party (3P), the app's third-party inference mode. Anthropic does keep the list of the organization's users along with the configuration that administrators have saved. That division applies to deployments whose configuration is delivered through the Enterprise Admin Console, the browser-based console where administrators edit settings.